The size limits of Claude Fable 5.2 (`claude-fable-5-2`) match those of Claude Opus 5:

- Context window: 1M tokens
- Maximum output: 128k tokens
- Prompt caching minimum: 512 tokens

Two other things carry across a migration between these models on Claude Platform. Mid-conversation system messages remain supported, and the restrictions that Claude Opus 5 places on prefill and on sampling parameters are still in force on Claude Fable 5.2.